`toolRunner.streaming()` changes where tool input validation belongs in Anthropic Java SDK code. The tool runner executes Claude's tool calls on the application's behalf, and in streaming mode it runs calls whose input is invalid JSON, skipping only those that `max_tokens` cut off. The check consequently moves into the tool. Without the runner, the application makes the call itself and can validate earlier, by looking at `stopReason()` and the input, which is `{}` when truncated or malformed, before running anything.